**`provider: bedrock`**

`provider: bedrock`, placed under `inference:` in the settings file, sends a self-hosted Claude Managed Agents server's model calls to Amazon Bedrock. A `region` goes beside it.

```yaml
inference:
  provider: bedrock
  region: us-east-1
```

Calls are signed with whatever the AWS SDK's default credential chain finds on the host. A task role or a pod identity can fill that role, and on a workstation it can be `AWS_PROFILE` or `AWS_ACCESS_KEY_ID`.